Which of the week's support conversations deserve a help center page? A team lead at an online scheduling service asks himself this on Friday, looking at a queue full of closed tickets, repeat questions and one bug that engineering hasn't fixed.

Anthropic's customer-support plugin includes a skill, `/kb-article`, that drafts knowledge base articles, and its description names four occasions for using it. One is a ticket resolution worth documenting for self-service. Another is the same question coming up again and again. A third is a workaround that needs to be published, and the fourth is a known issue that should be communicated to customers. The lead can sort his list against these four. The repeated question about calendar sync qualifies, and so does the open bug, both as a known issue and through its workaround. For each match he runs `/kb-article` with the issue or ticket.